**Writing the request when action items should become tickets**

Whether to include ticket filing in a request depends on the channel's tracker connection: ask for tickets only when that connection is able to create them. A team with several boards has one more detail to supply, which is the name of the board to use. Both rules apply when you instruct Claude Tag, in a project channel, to turn call transcripts into notes and filed tasks.